**Q: A project wrapped up and I want to get rid of its workspace. I keep looking for `workspaces().delete()` in the Anthropic Rust SDK and it isn't there. Am I in the wrong place?**

You're in the right place, but `client.beta().organization().workspaces()` has no `delete` method. Organization workspaces are archived rather than deleted. The call is `archive(WorkspaceArchiveParams)`, which sends `POST /v1/organizations/workspaces/{workspace_id}/archive`, a POST to an `/archive` path instead of an HTTP DELETE. Awaiting it returns a `BetaWorkspace`. The method is part of the SDK's beta namespace, along with the resource's `create`, `retrieve`, `update` and `list` methods.

```rust
// params: WorkspaceArchiveParams -> BetaWorkspace
client.beta().organization().workspaces().archive(params).await
```